**If my code fakes a `read_file` call to show Claude a shared file, does `read_file` have to be a real tool?**

Yes. Declare it on the first request, or add it later in a system message, and have your code answer Claude's own calls to it. After the next user message, append the call with its result directly behind it:

```json
[
  { "role": "user", "content": "Run the tests again." },
  {
    "role": "assistant",
    "content": [
      {
        "type": "tool_use",
        "id": "toolu_app_agents_md_1",
        "name": "read_file",
        "input": { "path": "AGENTS.md" }
      }
    ]
  },
  {
    "role": "user",
    "content": [
      {
        "type": "tool_result",
        "tool_use_id": "toolu_app_agents_md_1",
        "content": "The file's text"
      }
    ]
  }
]
```

The `tool_use_id` must match the `id`, and Claude answers after the pair. On models with preserved thinking, such as Claude Sonnet 5.6, leave both messages in place. Each new version of the file gets a fresh pair with a new `id`.